**Do I need Server-side Auto mode checks with the Claude API?**

*The Auto mode test steps mention a setting named Server-side Auto mode checks. I assume I have to switch it on so Anthropic reviews actions for our Claude Desktop on 3P devices. Correct?*

That assumption doesn't hold for your setup. When Claude Desktop on 3P uses the Claude API as its inference provider, meaning `inferenceProvider` is `anthropic`, the **Server-side Auto mode checks** setting has no effect.

While you work through "Test Auto mode checks on one device", skip any instruction that refers to the setting, and begin at **Start a Code session in Auto mode**. What tells you that the provider reviews Claude's actions is the diagnostic report: it needs a `verdict` line and no `no_verdict` line, for each model that users can select.